**Q: Our project has code that only gets compiled in some builds. I believe the Claude Security plugin's Early Reachability Audit would still cover it if one of our supported builds turns it on. Have I got that right?**

A: Yes. The Early Reachability Audit, stage 2 of the attack-surface-analysis skill in Anthropic's Claude Security plugin for Claude Code, includes compile-time optional code when any shipped or supported build enables it. A single such build meets the condition. The build variant is recorded the same way as the configuration options that a path requires: it is noted against the path as what must be in place to reach it. This matches the audit's general rule that reachability is computed regardless of configuration.